A developer maintains a Model Context Protocol (MCP) tool named `Send Report`, and customers' scripts call it by that name. He wants to adopt a standard name without breaking those scripts overnight.

SEP-986, the MCP proposal on tool name format created on 2025-07-16, is open about the break: the format is not backwards compatible for existing tools that use disallowed characters or exceed the length limit of 64 characters. The space in his tool's name is such a character. To minimize disruption, the proposal says that existing non-conforming names SHOULD be supported as aliases for at least one major version, with a deprecation warning. He would rename the tool to something like `send_report`, keep `Send Report` working as an alternate name, and warn its users.

SEP-986 is a Final, historical record, so the current MCP specification and its changelog take precedence.